**Textbook passage: the meaning of `null` on a plugin marketplace**

Four fields of the `plugin_marketplace` object in the Claude Enterprise Plugins API can be `null`, and each `null` says something specific about the marketplace. Interpreting them starts with the descriptive fields. The `id` begins with `marketplace_`. The `name` never changes during the marketplace's lifetime. The `owner` has the shape it has on a plugin, such as `{"type": "organization"}`. The `source` is one of `manual`, `github`, `gitlab` or `public_git`.

`sync_status` reports how the most recent synchronization turned out. Its values are `success`, `in_progress`, `failed_content`, `failed_transient`, `failed_auth` and `failed_limits`. It stays `null` until a synchronization is first attempted. A `manual` marketplace never makes that attempt, so its `null` is permanent and signals no fault.

`last_sync_ended_at` is `null` for a marketplace that is not synchronized. Otherwise it gives the time the latest attempt finished, regardless of result. One case needs care: a connected repository still waiting for its first synchronization shows the marketplace's creation time in this field.

`last_sync_read_sha` is likewise `null` for a marketplace that is not synchronized. When present, it names the commit that the last synchronization read from the repository. The plugin versions served to members did not necessarily come from that commit.

`default_installation_preference` depends on ownership instead of synchronization. A member's personal marketplace reports `null`. An organization marketplace reports the organization-wide value that applies to each of its plugins lacking its own setting, and a default that was never set appears as `not_available`, not as `null`.

Reading marketplaces takes an Enterprise Admin API key with `read:plugins`. The API excludes Claude Console organizations and organizations with HIPAA readiness enabled.